**Code review: a research assistant that switches web tools per request**

This Python helper builds the `tools` array for a research assistant on the Claude API, with prompt caching enabled. The constants are tool entries defined elsewhere in the application.

```python
def build_tools(needs_fresh_data, has_url):
    tools = [MEMORY_TOOL, *CUSTOM_TOOLS]
    if needs_fresh_data:
        tools.append(WEB_SEARCH_TOOL)
    if has_url:
        tools.append(WEB_FETCH_TOOL)
    return tools
```

**Comment 1, the `needs_fresh_data` branch.** Prompt caching reuses a request prefix ordered `tools` → `system` → `messages`, and a change at one level invalidates that level and everything after it. Turning web search on or off between requests discards both the system cache and the messages cache. On models with preserved thinking, adding the web search tool also invalidates the thinking blocks that follow the edit, and a request that sends them back can get a 400 error. Changing tools by appending a message avoids that error.

**Comment 2, the `has_url` branch.** Web fetch costs the same: enabling or disabling it invalidates the system and messages caches. Decide both flags once, when the conversation starts, and hold them steady.

**Comment 3, `CUSTOM_TOOLS`.** If this list grows, resist adding more branches, because modifying tool definitions invalidates the entire cache. Mark the rarely used tools with `defer_loading`, which keeps them out of the system-prompt prefix, and let the tool search tool find them. A discovered tool arrives as a `tool_reference` block in the conversation history, so the cached prefix survives.

**Comment 4, `MEMORY_TOOL`.** No change requested. Memory is a standard client tool and has no caching behavior of its own.